**Before I break anything on purpose, I'd like to get a picture of what we actually have. Can Claude help me look around through the Steadybit connector?**

Yes, discovery is one of the things the Steadybit connector supports. Claude can browse your environments, teams and services in Steadybit, the chaos engineering platform. It can also search targets, the term that covers hosts, containers, Kubernetes workloads and cloud resources. Those searches use Steadybit's query language, and Claude can then inspect the attributes of the targets it finds. One more thing is visible at this stage: which chaos actions your teams are allowed to use.